Before launch, a ski school's developer wants to run the same lesson-request emails through several fifth-generation Claude models and compare the student name and skill level that each one extracts. The test needs a list of model IDs that can return fixed fields.

Structured outputs on Claude Platform make Claude's response follow a JSON schema sent with the request. Seven Claude 5.x Opus, Sonnet and Haiku models support them: three Opus versions, three Sonnet versions and `claude-haiku-5-5`. This Anthropic Python SDK loop names all seven:

```python
import anthropic
from pydantic import BaseModel

class Lesson(BaseModel):
    student_name: str
    skill_level: str

client = anthropic.Anthropic()
email = "Booking for Mara, who is a beginner."

for model_id in [
    "claude-opus-5", "claude-opus-5-5", "claude-opus-5-6",
    "claude-sonnet-5", "claude-sonnet-5-5", "claude-sonnet-5-6",
    "claude-haiku-5-5",
]:
    response = client.messages.parse(
        model=model_id,
        max_tokens=4096,
        output_format=Lesson,
        messages=[{"role": "user", "content": f"Extract the lesson request from: {email}"}],
    )
    print(model_id, response.parsed_output)
```